**When a drive doesn't confirm a change made in Claude Code**

A change to a file in Claude Code can end without the drive confirming that it holds the new content. The place to look is the drive itself: see whether it still has free space and whether it is functioning. The change then needs to be made once more. Claude Code reports this situation with the message `EIO: the drive did not confirm that it stored the new content`.